**Lab exercise: generate and send a short-term Amazon Bedrock API key**

*Goal.* Authenticate to Claude in Amazon Bedrock, the Messages API on the `bedrock-mantle` endpoint, with a bearer token in place of signed requests. Bearer tokens are the least preferred authentication path and are meant for software that can't sign.

*You need.* An AWS account with Amazon Bedrock model access turned on for the Claude model that you will call. The AWS CLI is not required for this lab; it is an optional aid to credential management.

**Part 1: check your identity.** A short-term token takes on the permissions of the IAM identity that generates it. Confirm that yours holds both `bedrock-mantle:CallWithBearerToken` and `bedrock-mantle:CreateInference`. Long-term tokens require the same pair.

**Part 2: generate.** Open the Amazon Bedrock console, which can produce both token types, short-term and long-term, and create a short-term one. One of AWS's token generator libraries would also do for this type. Write down the AWS region, because the token works nowhere else.

**Part 3: send it with the SDK.** Set the environment variable:

```bash
export AWS_BEARER_TOKEN_BEDROCK="<token>"
```

**Part 4: send it over direct HTTP.** Use either header:

```
x-api-key: <token>
Authorization: Bearer <token>
```

Leave out everything related to signing, such as the `x-amz-security-token` header and the cURL options `--aws-sigv4` and `-u`.

*Question.* You generate the token at 09:00 and your AWS session ends at 11:30. When does the token stop working?

*Answer.* At 11:30. The limit is 12 hours or the end of the generating session, whichever arrives first.